To catch drop-offs with funnels, or to monitor web vitals, errors and slow queries, an OpenReplay user working in Claude can build interactive cards. Cards also serve to map user journeys, explore web analytics and track trends. This card-building ability belongs to the OpenReplay plugin for Claude, as described on its page in the Claude Marketplace.